A language-tutoring app is trying out a Claude API feature that is still in beta. Its Java developer has been keeping the names of beta flags in a hand-written constants file, and a typo in one of them has already cost an afternoon.

The Anthropic Java SDK ships beta-flag constants of its own, in the class `AnthropicBeta`. Referring to a constant lets the compiler catch a misspelled name. The class is imported like this:

```java
import com.anthropic.models.beta.AnthropicBeta;
```

The package is easy to confuse with its neighbour. `AnthropicBeta` is in `com.anthropic.models.beta`, with no `.messages` at the end. The longer package, `com.anthropic.models.beta.messages`, holds the beta-endpoint types such as `BetaMessage`, which go with `client.beta().messages()`. A wildcard import of that longer package will not bring in `AnthropicBeta`, so the tutoring app needs the separate line above.